Before a delicate migration, Hana wants to block a few extra tools for a single Claude Code run. Her employer enforces central permission rules, so she wonders whether her own command-line block will be thrown away, particularly if settings reload halfway through.

Her block holds. Under the managed setting `allowManagedPermissionRulesOnly`, which limits which permission rules from developers' settings apply, rules passed with `--disallowedTools` still take effect. So do the current session's `deny` and `ask` rules. They remain in force after Claude Code reloads settings mid-session. The reason is that these rules only restrict, so they can't widen what the managed rules grant.

Hana should check her version, though. Before v2.1.257, Claude Code dropped those command-line and session rules at the first settings reload.